**An auto-shop tablet that freezes mid-diagnosis**

Mechanics type a car's symptoms into a tablet app and watch Claude's running status notes while it works toward a diagnosis. The developer's parser assumes that every response runs to its finish, so an answer that ends sooner leaves the last note stuck on screen.

On the Claude API, these notes are progress updates, which belong to the thinking feature and arrive as blocks in the response. Only some models write them. Claude Platform documents three things that the parser depends on: where the blocks sit, how they stream, and how to handle responses that stop early. The developer should replace her guesses about position and streaming with the rules in the Progress updates reference, then add a code path for a response that stops early so the tablet doesn't wait indefinitely.